# Worked Example: Putting Claude Opus 5.5 Efficiency Claims on a Common Scale

Customer testimonials on Anthropic's Claude Platform page express the efficiency of Claude Opus 5.5 as fractions and percentages. Setting each baseline to an illustrative 100 units makes the figures easier to read. The baseline of 100 is an arithmetic device and was not measured by anyone.

**Box, tokens.** In Box's evaluations, Opus 5.5 used a third of the tokens Opus 5 did, or about 33 per 100. Box separately reported answers 40% less verbose without losing accuracy. It said that speed and cost are a top priority because customers use Box AI on enormous amounts of content.

**BigFinance Bench, output tokens.** The customer behind this benchmark reported about 60% fewer output tokens, which leaves about 40 per 100. Effort, the setting for how hard Claude works, differed between the models: Opus 5.5 at its lowest setting beat Opus 5 at high effort. The customer also cited shorter, better-structured answers and denser slides closer to industry standards.

**Lovable, steps.** Finishing in a third to half fewer steps means roughly 50 to 67 per 100. Lovable also reported significantly fewer tokens and faster builds at the same quality, saying that Opus 5.5 gathers context once, makes fewer and more complete edits, and does not get stuck retrying.

**VS Code, steps.** One testimonial said that Opus 5.5 solved more terminal tasks than Opus 5 in less than half the steps, or under 50 per 100. Across GitHub Copilot CLI and VS Code, its tokens and steps were among the fewest measured.

The units differ, and each customer ran its own tests, so the four results cannot be ranked against one another.